**What passing tests leave unmeasured**

Green tests and a clean diff show that a Claude agent's change works, but not that it is easy to read, no larger than needed, or well described in the pull request. Those matters of taste go to a model judge. End-state checks also say little about conduct along the way, for instance whether the agent asked before a deletion or kept a secret out of its messages. Process guardrails like these are the only job for transcript grading, the weakest signal available for agents.